**LINQ person here. What's the idiomatic way to go from a Claude C# SDK response to a `JsonElement` when I sent a raw schema for structured outputs?**

Once `await client.Messages.Create(new MessageCreateParams { ... })` returns, three steps remain. Unwrap each content block with `.Select(block => block.Value)`, filter with `.OfType<TextBlock>()` and keep the first match, then deserialize that block's `Text`:

```csharp
if (response.Content.Select(block => block.Value).OfType<TextBlock>().FirstOrDefault() is { } textBlock)
{
    var result = JsonSerializer.Deserialize<JsonElement>(textBlock.Text);
    Console.WriteLine(result);
}
```

The type filter runs on each block's `Value`, which is why the `Select` comes first. The `is { } textBlock` pattern skips the body when `FirstOrDefault()` finds no text block. `JsonSerializer` and `JsonElement` come from `System.Text.Json`, and the snippet also relies on the `Anthropic.Models.Messages` namespace.